The Message Batches API is a Claude Platform feature that Anthropic introduced on October 8, 2024. It processes large volumes of queries asynchronously: a developer submits a group of queries and downloads the results later instead of receiving each response in real time. Anthropic presented it as a lower-cost option and intended it for tasks that are not time-sensitive.